**My agent sometimes describes code it never opened. Can a prompt make Claude read first?**

Yes. Claude's latest models, such as Claude 4.6 and later, are already less prone to hallucinations in agentic coding, and this block from Anthropic encourages grounded answers further:

```text
<investigate_before_answering>
Never speculate about code you have not opened. If the user references a specific file,
you MUST read the file before answering. Make sure to investigate and read relevant
files BEFORE answering questions about the codebase. Never make any claims about code
before investigating unless you are certain of the correct answer - give grounded and
hallucination-free answers.
</investigate_before_answering>
```

It forbids guessing about unopened code and requires Claude to read any file the user names, plus other relevant files, before replying. A claim made without investigating is allowed only when Claude is certain of the answer.